# Decision guide: recording and entering Zoom breakout rooms from a desktop client

What a recording captures depends on its type and on where the recorder is. This guide applies the rules in the breakout rooms reference of the partner-built Zoom plugin for Claude (anthropics/knowledge-work-plugins) to Windows and macOS Meeting SDK apps.

**Is only the main session needed?** Cloud recording fits, because it records the main session, the meeting from which rooms are split, and no breakout rooms.

**Is a particular breakout room needed?** Local recording captures only the room that the recorder is in, so the recorder has to be there. The same holds for hosts, who cannot record rooms they are not in.

**Can this user enter that room?** The host may join any room. Co-hosts are restricted to rooms assigned by the host, and participants cannot join any room they choose.

**Is the client on Windows?** Use the `IMeetingBreakoutRoomsController` to list rooms, read each name and ID, then join and leave.

```cpp
IList<IBreakoutRoomsInfo*>* pRoomList = pController->GetBreakoutRoomsInfoList();
for (int i = 0; i < pRoomList->GetItemCount(); ++i) {
    IBreakoutRoomsInfo* pRoom = pRoomList->GetItem(i);
    wprintf(L"Room: %s (ID: %s)\n",
            pRoom->GetBreakoutRoomName(),
            pRoom->GetBID());
}
pController->JoinBreakoutRoom(L"room-id");
pController->LeaveBreakoutRoom();
```

**Is the client on macOS?** Ask the meeting service for a `ZoomSDKBreakoutRoomsController` with `getBreakoutRoomsController`, then call its request methods.

```objc
[boController requestJoinBreakoutRoom:@"room-id"];
[boController requestLeaveBreakoutRoom];
```

The same macOS controller has `requestCloseAllBreakoutRooms` for closing every room, and the reference annotates that call as host only.